**Q: Am I right that Anthropic's lesson planning skill won't ask about my curriculum or cross-subject integration before a social studies lesson?**

Yes. The social studies reference of `k12-lesson-plan-creation`, in Anthropic's k12-teacher-skills repository, tells Claude not to ask teachers about three things: Taking Informed Action, multi-discipline integration and curriculum context. It calls all three out of scope for the skill. Taking informed action is the civic application part of the C3 Framework inquiry arc that the lessons follow, but it is not something Claude is told to gather from the teacher. The inputs it is told to ask about, when missing, are grade band, topic or era, state, and optionally a compelling question and a specific standard or focus skill.